Who wrote the charter of an existing Model Context Protocol (MCP) group, and who signed off on it? Drafting fell to the group's own leadership: Leads for a Working Group, Facilitators for an Interest Group. Review and approval belonged to the Core Maintainers, and this held for Interest Group charters as well as Working Group ones. These assignments come from the transition rules in SEP-2149, MCP Group Governance and Charter Template (Final, created 2025-01-15).